**Exact conditions for the 400 on sampling parameters?**

*Writing request validation for an internal gateway in front of the Claude API. When precisely do `temperature`, `top_p` and `top_k` trigger an error?*

Your validator needs two branches, split on the API version of the request.

- **API version `2026-10-21`:** the three parameters were removed, so a request that includes any of them fails with a 400 error.
- **Earlier API versions:** the 400 error is returned when two things hold at once. The parameter is set to a non-default value, and the model is Claude 4.7 or later or Claude Mythos Preview.

The first branch depends on the version, while the second depends on both the value and the model. Stripping all three fields avoids the error in either case, and prompting is the recommended way to guide model behavior instead.